No model had ever completed every one of the tests Boris Cherny hands to each new release, by his own account, until one finally did. Where that model ran into difficulty, Cherny turned to a dynamic workflow, meaning Claude directing a group of subagents. The Claude Code creator shared this with Ramp's Rahul Sengottuvelu and Austin Ray on Office Hours with Boris Cherny, and the model he credited as first to do them all was Fable.